**Q: Our apps only reach Claude through `bedrock-mantle`, so one Deny statement should be enough to kill long-term Amazon Bedrock API keys, right?**

No, you need two. An Amazon Bedrock API key, also called a bearer token, works on both Bedrock endpoints: `bedrock-mantle`, which serves the Messages API, and `bedrock-runtime`, which serves `InvokeModel` and `Converse`. Each endpoint has its own IAM action and its own condition key, so a statement written for one endpoint doesn't cover the other.

As an administrator, write a policy containing one Deny statement per endpoint. In both statements, set `Resource` to `*` and add a `StringEquals` condition requiring that the endpoint's condition key equals `LONG_TERM`. IAM users covered by that policy can then no longer call Amazon Bedrock with long-term tokens.